Amara, a support engineer, spends her debugging sessions switching to her company's ticket system, copying details out and pasting them into Claude Code. The built-in tools handle files, search, execution and web access, but she wants Claude to work with that outside system directly.

MCP is the extension that connects Claude Code to external services and tools. Connected MCP servers load their tool names and server instructions at session start. Full JSON schemas stay deferred until Claude needs a specific tool, and tool search is on by default, so idle tools consume minimal context.

Once a server is set up using the MCP guide, two commands help:

```
/mcp
/context all
```

The first shows each server's connection status, and the second shows how many tokens each loaded MCP tool uses. Claude Code reconnects to remote servers automatically if they drop, and Amara can disconnect servers she isn't using.